Reusing the concurrent runner from an earlier tool-calling project, a food bank's volunteer-shift agent fires all of a turn's browser steps simultaneously. Names sometimes get typed before the field is clicked.

The browser use tool (`browser_toolset_20260801`) calls such a turn a batch action. It looks like parallel tool use, with several `tool_use` blocks in one response, but the blocks must run sequentially in the order given. The first failure halts the batch. The failed call gets the executor's own error text, and every later call gets `is_error: true` with a fixed sentence. This Python loop follows the rule, where `run` is the application's browser dispatcher:

```python
results, failed = [], False
for block in response.content:
    if block.type != "tool_use" or block.toolset_name != "browser":
        continue
    result = {"type": "tool_result", "tool_use_id": block.id,
              "toolset_name": "browser"}
    if failed:
        result["content"] = "Not executed: an earlier action in this turn failed."
        result["is_error"] = True
    else:
        try:
            result["content"] = run(block.name, block.input)
        except Exception as err:
            result["content"] = f"Error: {err}"
            result["is_error"] = True
            failed = True
    results.append(result)
```